Followrabbit is a plugin listed in the Claude plugin marketplace on claude.com. Its purpose is cloud cost optimization, and the infrastructure it targets is GCP. The listing describes it as "Cloud cost optimization for GCP infrastructure." The plugin does its work through the followrabbit CLI, a command-line tool that shares the plugin's name.